A developer at a museum audio-guide company built a cost dashboard that multiplies metered Claude usage by one cent, and the accountant asks whether the total includes tax. It does not. On Claude Platform on AWS and Claude in Microsoft Foundry, usage is metered in Claude Consumption Units (CCUs), the marketplace invoicing unit priced at $0.01 USD, and that metering is pre-tax. Tax is handled by the marketplace: AWS Marketplace for Claude Platform on AWS, and Azure Marketplace for Claude in Microsoft Foundry. A month showing 30,000 CCU represents $300.00 USD of fees before tax. The dashboard should label its figure as pre-tax, and the accountant should turn to the marketplace of whichever platform the audio guide runs on for the tax side.